**Getting an idle signal at the end of every turn**

Siobhan wrote a small host program that drives non-interactive Claude Code sessions and sends the next task when a session goes idle. After an upgrade, the idle signal arrives late whenever a background agent or workflow run outlasts the turn.

The delay comes from the default in Claude Code v2.1.269 or later: a non-interactive session keeps reporting a running status past turn end while such background work is live. Setting `CLAUDE_CODE_BG_TASKS_REPORT_RUNNING` to `0` opts out, and the session then reports an idle status to its host at every turn end.

```json
{
  "env": {
    "CLAUDE_CODE_BG_TASKS_REPORT_RUNNING": "0"
  }
}
```

The `0` value also requires v2.1.269 or later. With it set, idle is reported even while background work is still running, so Siobhan's program can't treat idle as proof that everything has finished.